**Reviewing a teammate's pull request: it calls `client.Files.New(...)` to send a file to the Claude API from Go. That looks plausible to me. Should I approve it?**

Ask for a change first. In the Claude API Go SDK, the Files API method that uploads a file is named `Upload`; it is not `New`, and it is not `Create` either. The struct that carries its parameters is `anthropic.FileUploadParams`. The corrected call looks like this, where `f` is an opened file:

```go
meta, err := client.Files.Upload(ctx, anthropic.FileUploadParams{
    File: anthropic.File(f, "upload_me.txt", "text/plain"),
})
```

While you are in the diff, confirm that the project uses Go SDK 1.65.0 or later, which `client.Files` with no beta header needs now that the Files API is out of beta.